A team on a 0.x release of the Claude API's Python SDK has two destinations to weigh, and each has its own procedure. Staying with API version `2023-06-01` means remaining on 1.x, and the work for that is the `anthropic` 0.x to 1.x SDK upgrade. Adopting API version `2026-10-21` means going to `anthropic` 2.x, which is a separate job: an API version migration. The steps of the 0.x to 1.x upgrade do not cover 2.x.